Canva allows 100 requests per minute, and an owner who hits quota mid-campaign is left with unfinished posts. The protection is to handle one calendar row at a time and wait 30 seconds before starting the next, so that roughly every 30 seconds brings at most 3 generations and 3 exports. Parallel calls are used only among a single row's candidates and exports. Status checks run at 3-5 second intervals, because polling faster spends quota and finishes nothing sooner. These pacing rules come from canva-creator, the campaign skill in Anthropic's small-business plugin.